To have Claude answer with JSON shaped like one of your Java classes, give that class to the request builder of the Claude Java SDK. Doing so determines the types on both sides of the call: the built parameters are a `StructuredMessageCreateParams<T>`, and the reply from `client.messages().create()` is a `StructuredMessage<T>`, with `T` being your class (`ContactInfo` below). The builder method that enables structured outputs this way is `outputConfig()`.

```java
AnthropicClient client = AnthropicOkHttpClient.fromEnv();

StructuredMessageCreateParams<ContactInfo> params = MessageCreateParams.builder()
    .model(Model.CLAUDE_OPUS_5_6)
    .maxTokens(1024)
    .addUserMessage("John wants an Enterprise demo. Extract the details.")
    .outputConfig(ContactInfo.class)
    .build();

StructuredMessage<ContactInfo> response = client.messages().create(params);
```